**I just added the Greenhouse plugin to Claude. My understanding is that a setup skill will tell me if an admin needs to grant something. Correct?**

Correct. The skill is called `configure`, and it sets up the Greenhouse plugin. It checks the connection, matches your Greenhouse user and lists your open reqs (job requisitions). On the access side, it shows which of the plugin's skills your MCP access unlocks, and it names the scopes that a Site Admin must add. Adding those scopes is the Site Admin's job; `configure` shows you which ones are needed.